**Why a Claude Enterprise member sees only the settings page at sign-in**

When someone in a Claude Enterprise organization signs in, arrives at their settings page and can't open any product, check their role and their groups. This is what happens to a member whose organization role is Custom and who belongs to no group, or whose groups were never given a custom role. Unlike User, Admin or Owner, which include built-in permissions, Custom grants nothing by itself, so that member is left without any permissions.